Enabling a Google Drive integration for an organization is logged in the Claude Compliance API activity feed, which is read with `GET /v1/compliance/activities`. The entry names the integration by a tagged ID such as "claude_sync_source_01HX...", found in the required `integration_id` string. To find these entries, look for `ClaudeGdriveIntegrationCreated` objects, which have the type `claude_gdrive_integration_created`.